**Five mistaken assumptions about chat and session tags**

Chat and session tags label chats and Claude Code and Cowork sessions outside claude.ai projects, and the Usage and Cost Analytics API can report on them. These reports are in beta for eligible Claude Enterprise organizations.

**"Members can put any tag on their chats right away."** An owner acts first. On the claude.ai tags page (claude.ai/admin-settings/tags), the owner sets the tag's **Chats and sessions** setting to **Optional** or **Required**. After that, members can tag chats and sessions that aren't in a project.

**"A report by project tag picks up a tagged chat."** Take a project with `cost_code` set to `CC-4410` that costs $200 USD, and a separate chat with the same tag that costs $50 USD. The report by project tag gives `CC-4410` $200 USD and leaves the rest without a value. Including chat and session tags brings the total to $250 USD.

**"Retagging a chat moves its past cost to the new value."** Usage that already happened holds on to its value after a tag change, and likewise after the chat or session moves into or out of a project. Some older usage is an exception once a move has occurred.

**"Perfect tagging empties the no-value row."** Some cost has no tag value even when a member tags every piece of work.

**"Every value in the report is one of ours."** A value that starts with `anthropic:unknown` isn't among the tag's values.